A company can place its own API key in a machine image, a secrets manager, or a development environment so that its authorized users can work with Claude. The same freedom covers credentials for a third-party inference provider. As long as billing goes to the key owner under an agreement with Anthropic (or the applicable provider), and nobody resells or intermediates the usage, this practice is not limited by Anthropic's authentication and credential restrictions for Claude Code.